The `traceparent` header on a Message Batch's create request controls whether the Claude API emits `anthropic.messages.create` OpenTelemetry spans for the requests in that batch. Sending the header with the sampled flag off turns those spans off for the batch, as in this example:

```http
traceparent: 00-4bf92f3577b34da6a3ce929d0e0e4736-00f067aa0ba902b7-00
```

In the Anthropic SDK, the sampled flag follows the application's sampler.